While reviewing a pull request, Hana notices that a teammate's request for an access rule leaves out the header that states a version date. She wonders whether to block the merge as a missing requirement.

The request goes to the Claude API's Get Federation Rule endpoint, `GET /v1/organizations/federation_rules/{federation_rule_id}`, which retrieves a federation rule, an authorization rule binding an external OIDC identity to Anthropic. On this endpoint the `anthropic-version` header is an optional string, so leaving it out breaks no requirement. If the team prefers to include it, Anthropic's example request sends the value `2026-10-21`:

```bash
curl https://api.anthropic.com/v1/organizations/federation_rules/$FEDERATION_RULE_ID \
    -H 'anthropic-version: 2026-10-21' \
    -H "Authorization: Bearer $ANTHROPIC_API_KEY"
```

What Hana does need to check is the credential. The endpoint requires an OAuth access token with the `org:admin` scope and does not take Admin API keys.